**Q: TypeScript snippet for stopping a running Claude Managed Agents session?**

Send an event of type `user.interrupt` through the SDK's beta sessions API:

```ts
await client.beta.sessions.events.send(sessionId, {
  events: [{ type: 'user.interrupt' }],
});
```

The first argument is the session ID, and the second holds an `events` array with the interrupt. The event moves ahead of pending user messages, the agent stops mid-task, and the session goes `idle`. While a session is paused at its budget, the same call is accepted but has no effect. In a multiagent session, leaving out `session_thread_id` interrupts every non-archived thread, the primary one included, so pass it when you want to stop a single thread.